**`expires_in` and the token response for Claude Tag**

`expires_in` is a field of the JSON body that an authorization server returns to Claude Tag's federated agent access, alongside `access_token`. The `token_type` field is optional, but when present it must be `Bearer`. If `expires_in` is missing, shorter than 5 minutes, or longer than 1 day, Claude exchanges a fresh token on every request. Your server's log then shows one grant for each request.